**Q: Doesn't Claude Code stop on its own after some default number of steps? I want my headless job kept short.**

There is no default limit on agentic turns, so you have to set one. In print mode, the only mode where it works, pass `--max-turns`:

```bash
claude -p --max-turns 3 "query"
```

That run is limited to three agentic turns. One detail matters if you send messages with `--input-format stream-json`. When the limit ends a turn while a message is still queued, the message stays queued and then starts a new turn with its own limit. In that setup, queued messages can keep the work going after the first limit is hit.